**Only getting 20 tunnels back from the Claude Tunnels API. Can I get more per call?**

Yes. Twenty is the default for `limit`, the optional query parameter on List Tunnels (`GET /v1/tunnels`) that sets the maximum number of tunnels returned per page. You can raise it as high as 1000:

```bash
curl "https://api.anthropic.com/v1/tunnels?limit=1000" \
    -H 'anthropic-version: 2026-10-21' \
    -H 'anthropic-beta: mcp-tunnels-2026-06-22' \
    -H "Authorization: Bearer $ANTHROPIC_API_KEY"
```

A single page holds at most 1000 tunnels; to read further, pass the response's `next_page` cursor as the `page` parameter. The Tunnels API is a research preview, requires the beta header above, and may change without a deprecation period.